**Where in a vendor's app does Claude look for a scheduled export?**

Four places. A scheduled export is a feature in which a system emails a report or drops a CSV at a set interval, and the discovery guide for the build-connector skill in Anthropic's small-business plugin tells Claude to look for it under the tool's reporting settings, scheduled reports, subscriptions, or automated delivery. This check is the fourth step of discovery, reached after native connectors, Zapier and a documented API. If one of those four areas has the feature, the owner turns it on in their own settings.